**Checking whether background tool work is offered on your cloud**

A logistics startup is choosing where to run a dispatch agent. Its route calculations take minutes, and dispatchers need replies in the meantime. Part of the company buys through AWS and part through Google Cloud, so the lead developer wants to know which platforms support this and whether it is generally available.

The capability is async tools in Claude Managed Agents, which lets the agent keep working and answer messages while tool calls run. It is in beta on three platforms: the Claude API, Claude Platform on AWS, and Claude Models on Google Cloud (Anthropic managed). It is limited to select models.

Requests need the beta header `managed-agents-2026-04-01`; beta headers give access to features before they join the standard API. With that header in place, the developer sets `async_tools` to `{"type": "enabled"}` at session creation.